A podcast platform generates episode summaries with a Go worker that calls the Claude API. Right now the worker has a single `if err != nil` branch that logs "summary failed", whatever went wrong. The developer wants a skeleton that separates a wrong model name, too much traffic, other rejections and network trouble.

The Claude API Go SDK supports that with one pattern. After `client.Messages.New`, `errors.As` checks whether the error is an `*anthropic.Error`, the type used for all non-2xx responses:

```go
_, err := client.Messages.New(ctx, params)
if err != nil {
    var apierr *anthropic.Error
    if errors.As(err, &apierr) {
        switch apierr.StatusCode {
        case 404:
            // bad model ID / resource
        case 429:
            // back off and retry
        default:
            // other API error
        }
    } else {
        // transport-level error
    }
}
```

The three switch arms cover responses from the API. The `else` arm covers transport-level failures, where the error isn't an API response.